**The "Monday operating pack" worked example**

"Monday operating pack" is the sample report in the output template of the report-builder skill, from Anthropic's small-business plugin. It illustrates the rule that each finding names the specific record or group and the number. One of its findings reads:

```
- Portland did USD 6,100, down 22% year over year. Every other location is up.
```

The template points out that the sample summary names the location, gives the number, states the trend length and proposes a next step. By contrast, it says, "Sales were mixed" would have said nothing.